**Spend cap vs. spend limit: same thing?**

*Claude Models on Google Cloud (Anthropic managed). What happens at each?*

They are two separate controls with different outcomes.

* **Monthly spend cap:** This comes with the usage tier. The Start, Build, and Scale tiers each carry one. When your organization reaches it, API usage pauses until the next month. Requesting higher limits is the way to raise the cap or regain access sooner.
* **Spend limit:** This is a lower amount that your organization sets for itself in the Claude Console. When you reach it, requests return the spend limit error.

Neither one takes effect instantly. Recent usage can take a few hours to count, so requests may keep succeeding past either threshold, and that usage is billed.